With a monthly spend cap of $200 USD on a developer's app, a customer hears from Anthropic once spend gets to $160, because the notice is sent at 80 percent of the cap. The same customer is emailed at the start, when the connection is made, and again if the customer unlinks the app. These messages are part of Linked billing, in beta on the Claude API, and their recipients are the organization's members who hold the Admin or Billing role.